Sofia has defined a weather function for Claude in her Python application, but she has not connected it to her agent yet. She expects to launch and babysit a second program to host it.

No second program is needed with the Claude Agent SDK. To register custom tools, she wraps them in a server with `create_sdk_mcp_server` (Python) or `createSdkMcpServer` (TypeScript) and passes that server to `mcpServers` in `query()`. This MCP server runs in-process inside her application, not as a separate process. In Python the option is written `mcp_servers` on `ClaudeAgentOptions`:

```python
from claude_agent_sdk import create_sdk_mcp_server, ClaudeAgentOptions

weather_server = create_sdk_mcp_server(
    name="weather", version="1.0.0", tools=[get_temperature]
)
options = ClaudeAgentOptions(
    mcp_servers={"weather": weather_server},
    allowed_tools=["mcp__weather__get_temperature"],
)
```

Here `get_temperature` is her function decorated with `@tool`. She then calls `query(prompt=..., options=options)`, and the `allowed_tools` entry pre-approves the tool's calls.